**Declaring an MCP server's URL and authorization server**

An MCP server used with workload authorization grants, the JWTs that a self-hosted Claude Managed Agents deployment trades for access tokens, publishes two values. The URL that agents call goes in `resource`, and the exact issuer URL of the authorization server is added to `authorization_servers`. Both the well-known address and any `resource_metadata` address from a `401` response must return the document without redirecting. The format is RFC 9728 metadata.